Marisol manages budgeting tools for a chain of bakeries and is sketching a workbook with a dozen tabs, one for each view that her managers have asked for. Before she writes the prompt, she wants to know how large a single request to Claude should be.

With Claude's Excel Skill (`xlsx`), which generates workbooks through the beta Skills API, a good size is 2-3 sheets per workbook. That recommendation comes from the Claude Cookbook notebook "Claude Skills for financial applications" (October 15, 2025), whose authors found in their testing that this size works reliably and generates quickly. The notebook uses the Anthropic Python SDK with `claude-sonnet-5-5`, and its own dashboard prompt opens with "Create a financial dashboard Excel workbook with 2 sheets".

Marisol therefore states a count of two or three sheets in each prompt and moves the remaining views into further, separately generated files.